The "Zoom Phone Smart Embed CRM Integration" use case, part of the partner-built Zoom plugin for Claude in Anthropic's knowledge-work-plugins repository, lists four skills under the heading "Skills Needed". The `phone` skill is marked as primary. The other three are `zoom-oauth`, `zoom-rest-api`, and `zoom-webhooks`. The use case concerns CRM communication workflows built from Zoom Phone Smart Embed, OAuth-authenticated Phone APIs, and webhook/event ingestion.